Suppose a colleague in Medallion's operations team doubts an answer the AI gave an engineer about an insurer's rule and wants to see how it was reached and whether anyone checked it. She can look, because every exchange with Claude Tag on payer rules happens in a Slack channel that anyone at the company can audit. Claude Tag is the beta product that lets Claude work in Slack as a teammate, and at Medallion it does not answer alone: in-house healthcare experts provide oversight and corrections. Anthropic's September 14, 2026 article reports this arrangement, and CTO Armaan Sarkar counted expert review among the reasons Medallion was comfortable rolling Claude Tag out.